A consultant wants to send a client a chart they can hover over, and the client may open it on a plane with no connection. The chartkit function `write_html(out, data, component_js, title, bg, font)`, in the graphing skill of the claude-tag-data-viz plugin (anthropics/claude-tag-plugins), produces a self-contained interactive page. It inlines React, ReactDOM, react-is and the Recharts charting library from the skill's `third_party/` directory, which is why the file opens offline. The JavaScript component supplied as `component_js` reads its data from `window.__CHART_DATA__` and renders into the `#root` element. A call looks like this, with `component` holding the JavaScript string:

```python
ck.write_html("out/report.html", data, component, title="What the chart shows")
```